# Forum thread: storing Claude compaction blocks in a typed database

> I persist compaction blocks (beta `compact-2026-09-04`, model `claude-opus-5-6`, thinking sent back) in a table with fixed columns. Requests succeed, but tool changes from my mid-conversation system messages are gone after a reload. Why no error?

**Answer.** Check whether your schema drops `tool_changes`. That field is where the block records tool changes from summarized `role: "system"` entries in `messages`, and the API applies them on each request containing the block. Without the field, the block is accepted and nothing gets applied. Store and return the block unmodified. The field also depends on the `inline-tools-2026-09-15` beta header, which belongs on the compaction request and on every request that includes the block.

> How do I repair sessions that already lost it?

**Answer.** State the tool changes again. Order the next request's `messages` as compaction block, kept turns (those following the block, if any), new `user` message, then a `role: "system"` message with the change. Leave all of that untouched later and add turns below it. Avoid inserting the system message before or among the kept turns, since on a model with preserved thinking that invalidates all kept thinking blocks after it. The same slot works for text instructions and effort levels, which stop applying once summarized.

> What about compacting a second time?

**Answer.** The new block covers the old summary plus every message following it in that compaction request, and any turns you exclude become the new block's kept turns. Thinking produced after a block was in place is bound to that block, and later compactions leave it valid when they meet the preserved-thinking conditions.